**A case lists IDs, and you need the content**

Listing Safety Cases through the beta Safety Cases API shows which messages Anthropic flagged, with entries like this one:

```json
"transcripts": [
  {
    "item_id": "msg_01XFDUDYJgAACzvnptvVoYEL",
    "user_profile_id": null
  }
]
```

An investigation needs the message and its recorded sender, so make a read for every entry. In Python, with `client` created as `anthropic.Anthropic()` (on Claude Platform, using a `flagged_messages:read` access token), the read is:

```python
item = client.beta.compliance.review.items.retrieve("msg_01XFDUDYJgAACzvnptvVoYEL")
```

What comes back has the type `compliance_review_item`.